**I'm new to generating Word documents in JavaScript. Where in the `docx` library do I actually define what a bullet list looks like?**

You define it on the `Document` itself, in the `numbering: { config: [...] }` array. Every entry in that array has a `reference`, which is the name paragraphs later use to join the list, and a `levels` array describing the format, marker text, alignment and indent. The docx skill tutorial (docx-js.md) in the resume-generator demo of anthropics/claude-agent-sdk-demos defines a bullet list this way:

```javascript
numbering: {
  config: [
    { reference: "bullet-list",
      levels: [{ level: 0, format: LevelFormat.BULLET, text: "•", alignment: AlignmentType.LEFT,
        style: { paragraph: { indent: { left: 720, hanging: 360 } } } }] }
  ]
}
```

The "•" character belongs here, in the level's `text` field, not in the paragraph's text.